# Loud and quiet mistakes in `ant apply` projects

Some errors stop `ant apply`, the `ant` CLI command (1.30.0 or later) that syncs Claude API resources with files. Others let it continue with a result you didn't intend. The second group is the one to look for when you read the plan.

## Mistakes that raise an error

| Mistake | Result |
|---|---|
| A path or glob, such as `../skills/*` under `skills` or `./tools/*.json` under `tools`, matches nothing | Error |
| A YAML or JSON file that matches no kind rule is named on the command line | Error |

## Mistakes that don't

**Naming a stray Markdown file.** A directory walk skips READMEs and CI configuration because they match no kind rule. `ant apply README.md` names the file explicitly, so it is treated as an agent.

**Counting on a vault's file name.** A `vault_staging.yaml` outside the kind directories and without a `type` field is skipped in a walk. `ant apply` takes no kind from such names because other tools use `vault.yml` for secrets. Put the file in `vaults/` or set `type: vault` (vault files need CLI 1.34.0 or later).

**Describing an agent that already exists.** Only resources in the lockfile, `claude-lock.json`, are managed. An agent made in the Claude Console or with `ant beta:agents create` can't be adopted, and a file describing it creates a second one.

**Assuming a deleted field is gone.** Reapplying clears it only if the API allows clearing. Otherwise it keeps its value, as do fields never set.

**Expecting a bare run to add new files.** With no arguments, `ant apply` reconciles the files that the lockfile tracks. The offer to add untracked resource files under the lockfile's directory appears only at a terminal.